Communications drafting was the most common trigger for converting employees who were skeptical of Claude at Jamf, according to Anthropic's case study of the company's Claude Enterprise rollout. Some employees at the Apple device management and security firm had worried that Claude would produce generic output. They changed their position once they saw a colleague use it to produce a strong first draft that could be refined in minutes instead of hours.